A former restaurant manager has an idea for a catering business app but cannot program, and she assumes that rules her out. Reid Robinson, Zapier's Lead Product Manager of AI, holds a different view, recorded in Anthropic's case study on Zapier and Claude Enterprise. He sees AI as a powerful tool for anyone who wants to start a business and says, "AI makes it much easier to turn ideas into reality." Robinson is excited about AI helping people without technical backgrounds build their own companies and create new things. The case study adds that technical skill was once a barrier and that AI is opening doors for a new wave of entrepreneurs.